**Quickly picking "auto-accept edits" in Claude Code plan mode**

While working in plan mode in Claude Code, a user may want to choose the "auto-accept edits" option with as little effort as possible. Version 2.1.2 added a keyboard shortcut for exactly that selection on January 9, 2026. The key combination assigned to it in plan mode was Shift+Tab.